`BetaRunnableTool` in Java, `BetaRunnableTool` in PHP and `Anthropic::BaseModel` in Ruby each supply a tool's input schema to the Claude API's beta tool runner, the SDK helper that executes tools when Claude calls them. They obtain the schema in different ways. Java generates it from an annotated input class. Ruby converts the model class into JSON schema. PHP uses a hand-written array passed as `definition`.

```java
@JsonClassDescription("Add two numbers together")
static class CalculateSum {
    @JsonPropertyDescription("First number")
    public double a;
}
```

```ruby
class CalculateSumInput < Anthropic::BaseModel
  required :a, Integer, doc: "First number"
end
```

```php
'input_schema' => [
    'type' => 'object',
    'properties' => ['a' => ['type' => 'number', 'description' => 'First number']],
    'required' => ['a'],
],
```